**Closing the ping gap on a k3s sandbox node**

Suppose one self-hosted Claude Managed Agents sandbox gets a ping reply from another on k3s, and `ip link` shows that the pods' interfaces have the `master` `cni0`. That name takes the place of `veth+` in the blocking rules:

```bash
iptables -w -t mangle -I PREROUTING 1 -i cni0 -p icmp --icmp-type echo-request -j DROP
ip6tables -w -t mangle -I PREROUTING 1 -i cni0 -p ipv6-icmp --icmpv6-type echo-request -j DROP
```

Without a `master`, write the interface prefix followed by `+`, as in `veth+`. Each sandbox node needs the `iptables` and `ip6tables` commands now and at each boot. Ping again and expect `100% packet loss`.